Samir already sends traces from his team's backend services, with credentials kept in the `OTEL_EXPORTER_OTLP_HEADERS` environment variable. Now he is wiring up the Claude add-in for Office, which reaches models through his company's gateway, and he wonders whether to reformat those credentials and spell out the full path.

Neither is needed for a custom OpenTelemetry collector in a direct provider deployment of Office agents (Amazon Bedrock, Google Vertex AI, or a gateway). The optional `otlp_headers` key takes authentication headers in the same format as that variable:

```
key1=value1,key2=value2
```

The `otlp_endpoint` key takes the collector's HTTPS base URL, such as `https://otel-collector.your-domain.com`. The add-in strips any trailing slash and appends `/v1/traces`.

If no spans arrive, Samir should check that `otlp_endpoint` has a value. When it is unset or empty, no custom collector is configured and the add-in falls back to default behavior.